**Q: I know the file and network calls are worth checking in a Claude Code mod. Which less obvious ones should I look for?**

Five more methods deserve attention on the `calls:` lines that `claude plugin validate` prints for a mod, a plugin that runs code inside Claude Code:

* `$.mcp.call` calls a tool on a connected MCP server, and no permission prompt appears.
* `$.agent.spawn` starts a subagent by running the `Agent` tool.
* `$.model.complete` makes model calls using the user's plan or API key.
* `$.prompt.submit` submits a prompt and can send it as the user's own words.
* `$.session.send` sends a message that the Claude of another session, subagent, or teammate reads.

Run the command on Claude Code v2.1.323 or later and read every `calls:` line.